**Q: We run model-graded evals in production. Can I count on an LLM judge to treat extra information in an answer the same way every time?**

Not fully. The recorded run of Anthropic's Claude Cookbook guide on retrieval augmented generation (RAG), published July 2, 2024, shows an inconsistency. The Claude 3.5 Sonnet judge usually accepted supplementary detail. It passed an answer on breaking tasks into subtasks that listed additional benefits such as clarity and traceability, since they did not contradict the reference. On a question about ways to experiment with Claude, however, it marked an answer incorrect for adding a method: following the Quickstart guide for API calls. The judge explained that this addition could not be verified against the Correct Answer, the reference, which mentioned only claude.ai and the web Console.